**Using the Claude Desktop banner as a settings test in Claude for Government**

The Claude Desktop banner, a setting under Appearance on the Claude for Government Config page, doubles as a quick test that agency settings are being delivered. An administrator sets a short banner there and then signs in to Claude Desktop. If settings are reaching the app, the banner should show after sign-in.